**Handoff note: provisioning the environment for our Linked billing worker**

To the infrastructure team: this worker uses an Anthropic SDK to send Claude API requests that customers' Claude organizations pay for. The feature is Linked billing, which is in beta.

**Confirm first.** Our OAuth app must already have client authentication, a default workspace and an operator service account, the identity that the worker acts as. The link-and-bill flow depends on all three.

**Mount two token files, not one.**

- `ANTHROPIC_IDENTITY_TOKEN_FILE` names the file with the federation JWT for the operator service account. Set it along with the account's other federation settings, which are also environment variables.
- `CLIENT_ASSERTION_FILE` names the file with the client assertion, the JWT that accompanies requests to `auth.claude.com`. Our identity provider issues it for the app's **Expected audience**.

These JWTs usually need different audiences, which is why they stay apart. The assertion rotates, so the worker follows the Linked billing samples and reads its file on every request. Some samples show `YOUR_CLIENT_ASSERTION_JWT` instead, and the same assertion goes in that spot.

**Leave two variables out.** Neither `ANTHROPIC_API_KEY` nor `ANTHROPIC_AUTH_TOKEN` may be set for the worker or for CLI runs. Either one would take priority over federation. If a base image or shared profile sets them, unset them.

**One exception.** The machine where we run cURL requests against the Claude API does need `ANTHROPIC_AUTH_TOKEN`, holding the service account's access token. Set it there and nowhere else.

**Static values.** Take our client ID and redirect URI from the app's page in the Claude Console. Any code adapted from a sample must use them in place of the sample's values.